**Question: What payload format does Anthropic expect GitHub to send so that a Managed Agents session starts? I can't find the schema.**

No such schema exists, because that request goes to your server and has no Anthropic-specific wire format. A handler that receives a GitHub push and calls `sessions.create()` is ordinary application code on your side.

Managed Agents webhooks run in a different direction: from Anthropic to you. They are HMAC-signed POSTs to your HTTPS endpoint that report session and vault state, with event types such as `session.status_idled` and `vault_credential.refresh_failed`, and you verify them with the beta SDK method `client.beta.webhooks.unwrap()`.

An app can use both flows. Your GitHub handler creates the session, and a separate endpoint registered in the Console hears from Anthropic when that session changes state.